Per 1,000 verified views, per approved post, or from a pool: these are the three ways a brand can pay creators for posts, according to a plugin listing in the Claude marketplace. The first ties pay to verified views, the second to each post that gets approved, and the third draws pay from a pool. They belong to Hermoso creator campaigns, and the listing is the one for Hermoso Creators & Affiliates.